**When to write to your Anthropic account team about a cloud account link**

Most of the work of linking a cloud account happens in Anthropic's Verification Portal and in your cloud. In the situations below, a message to the account team comes first. Each one has a sample opening line.

**Retention terms already in place.** The account has zero data retention (ZDR) or a data retention exemption.
> "This account has a data retention exemption. How should we proceed before linking it?"

**ZDR for your end customers.** Plan how eligible traffic will be separated before linking any account at all.
> "We offer ZDR to end customers and want to settle traffic separation before we link."

**An account shared across organizations.** Another of your Anthropic organizations uses it, such as the one behind Claude Models on Google Cloud (Anthropic managed) or Claude Platform on AWS.
> "Our Claude Platform on AWS organization already uses this account."

**AWS GovCloud (US).** This covers the GovCloud account and its associated standard account alike.
> "The account we want to link is the standard account associated with our GovCloud (US) account."

**Two purposes, two organizations.** Normally a program link comes from the organization holding or applying for the program, and a link for sending user profile IDs comes from the organization that creates user profiles. If these differ and you need both, ask.
> "Which of our two organizations should link this account?"

**Customers on Claude in Microsoft Foundry.** If your customers use Claude through your product there, skip linking the Azure subscription. The account team links the Foundry organization.
> "Please link our Foundry organization."